`bundle_on_call` tells the caller that a Claude Tag Bundle is managed in claude.ai and can't be changed through the API. The beta Create Bundle Credential endpoint (`POST /v1/organizations/claude_tag/bundles/{bundle_id}/credentials`), which adds a secret for an outside service to the Bundle named by `bundle_id`, returns this code with HTTP status 400. It is the value of `error.details.error_code` in the response body.